To get a day of meals for an athlete from Claude, asking "What should this person eat?" is a weak start, because the question leaves the deliverable unstated. The instruction "Generate a one-day meal plan for an athlete that meets their dietary restrictions." replaces it. This before-and-after rewrite is the worked example of the clear and direct technique in the Claude Academy course "Building with the Claude API."